# Choosing a Zoom Meeting SDK for Linux example

The Zoom plugin for Claude lists eight examples and two sample repositories in its guide to the Zoom Meeting SDK for Linux, the C++ SDK for headless bots and server-side integrations. The right one depends on what the bot must do.

**New to the SDK?** Begin with SkeletonExample. It is a minimal join-meeting example, and the guide marks it as the place to start.

**Want to see everything together?** AllInOneExample is the complete demo with all features.

**Working on a meeting feature?** ChatExample shows in-meeting chat. BreakoutExample shows breakout room management.

**Handling raw media?** Four examples apply:

- To receive, GetRawVideoAndAudioExample subscribes to raw audio and video streams.
- For API-based raw data access, use GetRawVideoAndAudioAPIExample.
- To send, SendRawVideoAndAudioExample supplies custom video and audio as a virtual camera and microphone.
- For raw data with RTMS integration, use SendRawVideoAndAudioWithRTMSExample.

**Looking for a full repository?** Both are in Zoom's GitHub organization:

| Repository | Purpose |
|---|---|
| `zoom/meetingsdk-headless-linux-sample` | Official headless bot with Docker |
| `zoom/meetingsdk-linux-raw-recording-sample` | Raw audio/video access |

A developer who plans to run a bot without a UI in Docker would pick the first repository, and one who needs the raw streams would pick the second.

One warning from the guide covers reference samples in general: they may have outdated method names. Method signatures copied from a sample should always be verified against the actual SDK header files, which the guide treats as authoritative.